Kenji maintains a nightly script that archives tutoring conversations from an agent on Claude Managed Agents. Long threads arrive cut short, and his workaround has been to re-run the same request and hope for more.

The beta List Session Thread Events endpoint in the Claude API pages its results with a cursor. Each response includes `next_page`, an opaque string that stands for the next page, or null when there are no more results. The request accepts an optional string query parameter, `page`, where that cursor goes:

```bash
curl "https://api.anthropic.com/v1/sessions/$SESSION_ID/threads/$THREAD_ID/events?page=$NEXT_PAGE" \
    -H 'anthropic-version: 2026-10-21' \
    -H 'anthropic-beta: managed-agents-2026-04-01' \
    -H "Authorization: Bearer $ANTHROPIC_API_KEY"
```

A cursor looks like `page_MjAyNS0wNS0xNFQwMDowMDowMFo=`. Being opaque, it is passed back as received rather than built or parsed. Kenji's loop should repeat until `next_page` is null.